Critical is the top severity level in Claude Security, which is in beta for users on Enterprise plans. A Critical finding is exploitable over the network by anyone, with no login, no action by a victim, and no special conditions. It also lets the attacker both read and change data. A typical example is unauthenticated remote code execution in an internet-facing service.